PR Steward, the agent that works on open GitHub pull requests, receives a selected set of comments in an Anthropic-hosted environment. Anthropic's service sends the session comments and reviews from three groups: the pull request's author, people with write access to the repository, and bots. The selection has an exception. When the session reads the pull request directly, whatever anyone else wrote there is visible to it as well.